**Compiling the TypeScript MCP weather server and setting its file mode**

Building the weather server from the TypeScript Model Context Protocol (MCP) quickstart involves two actions in order: run the `tsc` compiler, then give `build/index.js` the mode 755 through Node's `chmodSync`. One script entry chains them:

```json
"build": "tsc && node -e \"require('fs').chmodSync('build/index.js', '755')\""
```

That entry sits under `scripts` in the project's `package.json`. The same file points to the compiled output with `"bin": { "weather": "./build/index.js" }`, declares `"files": ["build"]`, and sets `"type": "module"`.